The owner of a commercial cleaning company has installed Anthropic's small-business plugin and expects his customer database to be ready to use, but he finds no Salesforce entry among what the plugin brought along. He wonders whether the installation went wrong.

It did not. The plugin's `crm-autopilot` skill reaches Salesforce through the Headless 360 server, and the business owner adds that server himself as a custom connector. It is absent from the plugin manifest for two reasons: the server's address is specific to each Salesforce org, and it has its own OAuth client. So the cleaning company owner adds Headless 360 as a custom connector for his org, and the skill's Salesforce steps then run through it.